**Does an eDiscovery integration need the delete permission too?**

*We're wiring an eDiscovery tool to the Claude Compliance API. It pulls chats and files and never removes anything. The form offers `delete:compliance_user_data`, and I'm unsure whether reads depend on it.*

Leave it unselected. An eDiscovery tool that reads chats and files but never deletes them does not need `delete:compliance_user_data`. Reading chats and files comes from a different scope, `read:compliance_user_data`.

On a Compliance Access Key, the delete scope grants deleting user chats, files, projects, and code artifacts, and those deletions are permanent. Because scopes can't be edited after the key is created, a key that includes the delete scope keeps that ability until you replace it.